A freight dispatch console catches up on past activity after reconnecting, then starts listening live. Occasionally a tool request that arrived between those two steps is never answered. With Claude Managed Agents the fix is ordering: open the session's event stream first, then list history, on the first connection and every reconnection. The Python reference tool loop (`anthropic` 2.19.0+, Python 3.11+) follows this pattern:

```python
from anthropic import AsyncAnthropic

sessions = AsyncAnthropic(max_retries=10).beta.sessions

async with await sessions.events.stream(session.id) as stream:
    async for event in sessions.events.list(session.id):
        track(event)
    async for event in stream:
        track(event)
```

The stream is already open while history loads, so no event falls into a gap. `track` is the client's event handler; in the reference loop it skips IDs it has already seen, which handles events that arrive by both routes.